How do you know a saved copy of your database is usable without shutting anything down? A developer at a furniture marketplace has been judging by file size, and she assumes a real check means taking the listing-writer agents offline for an evening.

No downtime is needed. Self-hosted Claude Managed Agents backups are tested by loading them into a second database, named `<database>_restored`, while the deployment keeps running on its current one. The test has three parts:

1. Create the second database.
2. Decrypt the backup with `age` and load it with `pg_restore`.
3. Delete the second database.

The backup passes if it loads with no error, and that is the whole criterion. A server must not be started on the second database, because it would run the backup's unfinished turns again and call the inference provider and MCP servers. With the Files API in use, it could also delete stored files.